Priya's agent reviews equipment maintenance logs for a shipping company. Late in long runs it misremembers part numbers that it read near the start, although no request has failed for exceeding the token limit. She had assumed that recall would hold steady until the window was full.

Her symptom matches context rot. Studies using needle-in-a-haystack style benchmarks found that as the number of tokens in the context window grows, a model's ability to recall information from that context accurately goes down. A long-running agent may therefore get less out of each token well before the hard limit.

The remedy is to keep the window lean, and Anthropic's API has first-party support for doing so. Server-side compaction summarizes a long conversation. Context editing includes tool-result clearing, which drops old results that can be fetched again. The memory tool moves notes into persistent external storage.